Signatures are the most common root cause of Zoom Meeting SDK problems, according to the Meeting SDK forum-questions reference in the Zoom plugin, a partner-built Claude plugin in Anthropic's knowledge-work-plugins repository. Its first rule on the subject is to generate the signature server-side only. The accompanying warning is that the SDK Secret must never be exposed in browser or mobile client code.